**How to unlink a Sign in with Claude user in the Claude Console**

A sign-in connection links your app to a user's Claude account in Sign in with Claude, which is a Beta Service. You can end one by hand in the Claude Console. You need the Admin role to view connections, and it helps to know the user's `sub`, the claim in their ID token that identifies them.

1. Go to the OAuth apps page in the Claude Console and open your app.
2. Open the **User events** tab. It shows every sign-in from the last 28 days, along with a **Connection ID** for those that have one. When the sign-in used the `openid` scope, **Identity** displays the `sub`.
3. Locate the user's `sub` and copy their most recent **Connection ID**.
4. Switch to the **Overview** tab and find the row carrying that ID. The **Linked customers** section there lists active connections of all types, and sign-in connections are the ones of type `individual`.
5. Open the row's menu, select **Unlink**, and confirm.

The detour through **User events** is needed because an `individual` row on **Overview** does not name its user. The ID is what ties the person to the row. When you can't find the ID, ask the user to unlink your app on claude.ai, where the control is in **Settings > Account** under **External apps you signed in to with Claude**.

Check the ID before you confirm, since an unlink is permanent. Restoring the link takes a fresh sign-in in which the user approves offline access (the permission for your app to keep access), and the result is a new connection.